A best-effort retry under fallback credit goes through even when its credit token fails. Fallback credit is the Claude Platform beta that bills cached tokens at the cache read price when a refused request is retried on another model. If the token fails on a best-effort retry, the request succeeds and is billed at the normal price, and it is never credited later. Logging the response field `usage.fallback_credit.status.reason` lets a developer find the cause of the token failure.